`read_page`, a member of Claude's browser use tool (`browser_toolset_20260801`), can be scoped on large pages: `filter: "interactive"` or a container's `ref` returns a focused subtree of the accessibility tree. A tree read of a typical page often costs fewer input tokens than a screenshot, and it supplies element references that Claude can act on immediately. Screenshots are still the right observation when visual layout, images or rendering state matter. A scoped call's `input` looks like this:

```json
{ "filter": "interactive" }
```